**Q: I figured there's no point listing criteria when I ask Claude Cowork to compare proposals, since it'll choose the same ones I would. Am I wrong?**

Don't count on a match. Anthropic's Claude Cowork product guide advises defining your criteria up front when comparing options across documents. If you don't, it says, Claude Cowork will pick reasonable ones, "but they may not be your reasonable ones." The guide's vendor comparison example spells the criteria out in the prompt itself: "Extract from each: price, implementation timeline, what's included, what's extra, SLAs, and references." Each criterion then becomes a column in the resulting spreadsheet, with one row for each option being compared.